**Switching vim mode on or off in Claude Code**

To toggle vim mode in Claude Code from release 2.1.92, a user opens `/config` and changes the Editor mode option. This route took over because the dedicated command was taken out in that version. Two slash commands were removed in 2.1.92 altogether: `/vim`, whose job moved to the configuration menu, and `/tag`.